On-demand compaction, a Messages API beta on the Claude API (header `compact-2026-09-04`), summarizes the messages you send into a signed `compaction` block. You decide when to compact, and the request can run in the background. Recent turns can be kept word for word after the summary. On models with preserved thinking, the thinking in those kept turns can stay valid.